**Q: So we've got a bunch of Cisco and Polycom conference rooms, and I'd love a little tool that adds them, edits them, removes them and shows them all in Zoom. Which scopes should I be looking at?**

You want the managed room endpoints in the Cisco/Polycom Rooms group of Zoom's Conference Room Connector (CRC) API. The Zoom plugin in Anthropic's knowledge-work-plugins repository maps them to granular OAuth scopes. Adding a room uses `crc:write:room`, editing one uses `crc:update:room`, and removing one uses `crc:delete:room`. Showing them all uses `crc:read:list_rooms`, and fetching a single room uses `crc:read:room`. Each of these ends in a level, either `:admin` or `:master`, so a complete scope looks like `crc:write:room:admin` or `crc:read:list_rooms:master`.